A logistics coordinator at a freight broker has a Celigo export that should write each file to a path assembled from values in the record. The templated path keeps coming out wrong, and she cannot see which part of the expression is at fault.

The Celigo plugin for Claude has a slash command for this:

```
/celigo-handlebars
```

It authors or debugs a Celigo Handlebars expression, the template syntax in question, using the helper catalog. The command applies to expressions in six places: a mapping, an HTTP body, SQL, a URI, a filter, or a file path. Her broken file path is a debugging case. If she later needs a new expression for an HTTP body or a filter, the same command can author one.